**Q: Where can I see what Claude has saved about me? I use Claude Duet too, so is all of that on the same screen?**

To view your saved memory in Claude's new memory experience, go to Settings > Your Claude and select "Open" next to Claude's memory. With the older Settings layout, go to Settings > Memory. That view shows your saved memory, but it doesn't include Claude Duet's working notes, so you won't find them there. If you want to remove those working notes, delete your Claude Duet data.